A managed security provider runs a phishing analysis service on Claude Mythos 5 and several smaller tools on other Claude models. Its platform engineer keeps a hand-edited calendar of when each model might stop being available, pieced together from chat messages, and no longer trusts it.

Claude Platform's "Model deprecations" page is the reference for this. It lists the lifecycle status and retirement commitments for every Claude model, so a single page covers all of the provider's tools:

```
https://platform.claude.com/docs/en/about-claude/model-deprecations
```

Claude Mythos 5 shows what the two items look like. Its status is Active (verification required), and its retirement is not sooner than June 9, 2027. The engineer can check each calendar entry against the deprecations page when planning a move, such as one to Claude Mythos 5.2, the current Mythos model.